The manual update sub-mode of `/ip-legal:portfolio --update`, in the ip-legal plugin of Anthropic's claude-for-legal repository, records a filing that the user reports, such as "We filed the §8 for TM-US-001 on March 4, specimen attached." The skill tells Claude to set the matching deadline to `status: filed`, record `filed_date`, and compute the next deadline in the asset's lifecycle. For a §8 trademark declaration, the skill gives that next deadline as the §9 renewal 10 years out. When the user's role is Non-lawyer, the deadline cannot be set to `filed` until the user gives an explicit yes at the skill's consequential-action gate.